**Question:** At my last job I scripted member management with an admin key from the Claude Console. My new employer is on Claude Enterprise. Is it the same credential here?

**Answer:** No, a Claude Enterprise organization uses its own kind: the Enterprise Admin API key. The Admin API, which manages things such as members and invites, takes it. So does the Compliance API, which reads activity records, and so does every other API listed on the Enterprise Admin API key scopes page.

The Console Admin API key and the `org:admin` token are the credentials for Claude Console organizations at `platform.claude.com`, where they reach the whole organization. An Enterprise Admin API key reaches only what its scopes allow. Like any Admin API key, it can't call Claude.